To find out what an RBAC Role really grants after the beta Claude Connectors API (Claude Enterprise only) failed to determine it, begin by requesting the page a second time from List Connector RBAC Roles. Should `permission` stay at `unknown`, go to the role's own permission list. That list comes from the List RBAC Role Permissions endpoint, and the key used there must hold a scope that it accepts, such as `read:org_audit`.